# Actions with no undo in a GKE install of Claude Managed Agents

A few operations on self-hosted Claude Managed Agents cannot be reversed, and each has a safeguard that comes first.

**Moving to a newer GKE minor version.** GKE cannot take a cluster back. An install of release 0.16.0 therefore stays on 1.35 with automatic upgrades held. For a new install of the latest release, upgrading to 1.36.3-gke.1767000 or later beforehand is preferred, and 1.35.2-gke.1269000 is the minimum for the Agent Sandbox add-on. Enable the add-on with `gcloud beta container clusters update <cluster> --enable-agent-sandbox`, and check for a needed migration if it was already on, even without sandboxes. Below 1.36.3-gke.1767000 the install uses the `v1alpha1` API and an automatic upgrade can break sandboxes, so hold upgrades and migrate the sandboxes before the hold ends.

**Upgrading from a release that kept deleted sessions' volumes.** The upgrade erases those volumes for good. Copy needed files out first.

**Deleting a leftover sandbox object by hand.** This frees the volume of a session that was deleted without archiving, and it takes the `/workspace` files along. Find the ID after `session_id` in the dispatcher's log, then query the server with its port forwarded and `ANTHROPIC_API_KEY` set:

```bash
kubectl -n cma logs deployment/cma-dispatcher --since=6m \
  | grep "could not check the claim's session" | grep "403 Forbidden"
ant --base-url http://127.0.0.1:8400 beta:sessions retrieve --session-id <session-id>
```

Stop if a session is printed. Proceed only on `404 Not Found` with `Session not found`:

```bash
kubectl -n cma delete sandboxes -l anthropic.com/session-id=<session-id>
```

The storage class can change the outcome of a deletion. Under the reclaim policy `Retain`, a volume's disk and files survive every deletion, an uninstall included.